**Q: How does Claude know which of its calls my result belongs to? Does it match on the tool's name?**

The link is an ID. In the Claude Messages API, each `tool_use` block (Claude's request to run your tool) has an `id`, and your `tool_result` block copies that value into `tool_use_id`.

Placement matters too. Append an `assistant` message holding Claude's earlier `response.content`, then a `user` message whose content list contains the `tool_result`. In the Anthropic Python SDK, where `tool_use` is the block taken from `response.content`:

```python
weather = "15 degrees Celsius, partly cloudy"  # your tool's output
messages += [
    {"role": "assistant", "content": response.content},
    {
        "role": "user",
        "content": [
            {"type": "tool_result", "tool_use_id": tool_use.id, "content": weather}
        ],
    },
]
```

Send the extended `messages` list in your next request.